**Decision guide: does the Tella connector for Claude fit the way you work?**

*Do you keep videos in Tella?* The connector operates on a Tella library. Tella is a recording and sharing tool for screen recordings, demos, tutorials and talking-head videos, and its Claude marketplace listing describes it as "the easiest way to record and share great-looking videos."

*Do you record often?* Tella's listing presents the connector as suited to founders, educators and teams who record frequently and want editing to take minutes rather than hours. That description is Tella's listing speaking about its own audience.

*Is cleaning up raw takes a regular chore?* A single request to Claude can cover silences, filler words and mistakes together. An educator with a newly recorded tutorial, for instance, could ask for all three to be removed in one message.

*Does your library need organizing?* From Claude, a user can search videos and manage playlists, tags, chapters and thumbnails. A team with many demos could ask Claude to find a particular video and then tag it or place it in a playlist.

*Do you want to finish in the same place you edit?* Setting thumbnails, adding collaborators and exporting completed videos can all be done without leaving Claude.

Someone who answers yes to the first two questions matches the audience that the listing names. The last three questions correspond to features the listing titles "Clean up recordings," "Organize your library" and "Share and ship."